Claude Platform on AWS and Claude Models on Google Cloud (Anthropic managed) each have their own way to attach an encryption key with the Anthropic Terraform provider. For a provider block on Claude Platform on AWS, declare `anthropic_external_key` and set `external_key_id` on an `anthropic_workspace`; attaching checks the key. For one on Claude Models on Google Cloud, apply `anthropic_external_key`, then open the Claude Console to verify the key and attach it. Grant Anthropic access to the key beforehand in both cases, and remember that an attached key can't be detached or replaced.